`display_`, with a trailing underscore, is how the typed Ruby class spells the `display` field of `thinking` for Claude Messages API requests. That field sets which text the thinking blocks hold. When the `thinking` value is written as a plain Ruby hash, the key is `display:` with no underscore:

```ruby
thinking = {type: "adaptive", display: "summarized"}
```